Reading back over his design spec for a clinic app, Viktor notices that it lists every button and field but says nothing about the experience of using them. He also fixed contrast problems only after a final check flagged them.

Claude Academy's lesson "Discernment for user experience", in the "AI Fluency for Builders" course, poses two reflection questions that cover these habits. The first asks how much of the design spec describes what the interface does versus how it should feel to use. The second, asked after running the accessibility check, is whether accessibility was in mind from the start or added at the end. Viktor's honest answers are "almost all function" and "at the end", which shows him what to add to his next spec.